**Smallest prompt Claude Opus 4.8 will cache?**

1,024 tokens. That was the minimum cacheable prompt length for prompt caching on Claude Opus 4.8 when the model launched on May 28, 2026, and it was lower than the minimum on Claude Opus 4.7.

In practice, a 1,200-token block of reusable instructions cleared the Claude Opus 4.8 threshold, while an 800-token block fell under it. If you moved from Claude Opus 4.7 and had ruled out caching for some short prompts, count their tokens again against 1,024. Treat the figure as specific to Claude Opus 4.8, since these two models already differed.